Dana's nightly script asks Claude Code for a high effort level and parses the `json` output. She suspects the runs aren't getting the level she requested, yet nothing on screen complains and nothing fails.

Her company uses Claude Enterprise, and an organization effort limit, a maximum effort level that admins set per model for each custom role, explains the behavior. Levels above the cap aren't offered in the `/effort` picker. Naming a higher level with `--effort` or `/effort` runs at the cap instead.

Where the warning appears depends on how the run starts. A plain-text `--print` run started with `--effort` above the cap prints a warning on stderr that names the requested and applied levels. In interactive sessions, with `json` or `stream-json` output, or in background agents, that warning goes to the debug log. Dana should look in the debug log, or rerun once as plain-text `--print` and read stderr.